# Code review: a batch lister built on the Anthropic Java SDK

A pull request adds a job that prints all message batches from the Claude API, using the Anthropic Java SDK and JDK 25's `IO.println`:

```java
AnthropicClient client = AnthropicOkHttpClient.builder()
    .fromEnv()
    .build();

BatchListPage page = client.messages().batches().list();
for (MessageBatch batch : page.items()) {
    IO.println(batch);
}
```

**Comment 1: only the first page is read.** `page.items()` holds the items of a single page. Page-at-a-time iteration needs a loop that exits when `hasNextPage()` returns false and calls `nextPage()` otherwise:

```java
BatchListPage page = client.messages().batches().list();
while (true) {
    for (MessageBatch batch : page.items()) {
        IO.println(batch);
    }

    if (!page.hasNextPage()) {
        break;
    }

    page = page.nextPage();
}
```

**Comment 2: this job does nothing per page.** Writing `for (MessageBatch batch : page.autoPager())` is shorter, since `autoPager()` walks through all results and requests more pages on its own. For a preview of 50 batches, `page.autoPager().stream().limit(50).forEach(batch -> IO.println(batch))` does the work.

**Comment 3: the planned retry wrapper overlaps with the client.** The pull request description proposes a hand-written retry loop as a follow-up. The SDK already retries certain errors twice at most by default, three attempts counting the original. If more are wanted, the builder has `maxRetries`. The same builder accepts a `java.time.Duration` as the default timeout for all method calls:

```java
AnthropicClient client = AnthropicOkHttpClient.builder()
    .fromEnv()
    .maxRetries(4)
    .timeout(Duration.ofSeconds(30))
    .build();
```